**`sandbox.enabled` in Claude Code user settings**

`sandbox.enabled` is the Claude Code setting that turns the sandbox on. In Claude Code 2.1.359, released January 5, 2027, its reach changed: a value placed in your user settings began to apply in every project. The release also named the way to make an exception. If one project should run without the sandbox, open Claude Code in that project and run this command there:

```
/sandbox
```